Cutting token usage on Claude Opus 4.8 is reasonable when cost matters and some loss of intelligence is acceptable. The level of the effort parameter (intelligence versus token spend) suited to that case is `medium`. Difficult workloads may get too little thinking there. The first correction is a higher effort level, and direct instructions in the prompt remain available for developers who want more precise control.